# Self-Check: True or False on the Anthropic Go SDK

Decide whether each statement about calling the Claude API from Go is true or false, then read the explanation.

**1. "An API key is the only authentication option for the Go SDK."**
False. Workload Identity Federation is another of the authentication options.

**2. "A response from `client.Messages.New` needs converting before it joins the conversation history."**
True. The history is a `[]anthropic.MessageParam`, and the `ToParam()` method produces an entry of the right kind:

```go
messages = append(messages, message.ToParam())
```

**3. "On the second turn of a chat, only the newest user message goes in the request."**
False. The program appends the converted response, appends the next user message, and sends the whole slice again:

```go
messages = append(messages, message.ToParam())
messages = append(messages, anthropic.NewUserMessage(
	anthropic.NewTextBlock("And in winter?"),
))
```

**4. "In a tool-calling loop, `Tools` is set on the first request only."**
False. A tool-calling loop repeatedly sends the conversation, runs any functions that the response asks for, and returns their output. Each pass gives `client.Messages.New` both `Messages` and `Tools`, the latter being a `[]anthropic.ToolUnionParam`.

**5. "Three tool calls in one response are answered with three user messages."**
False. The loop collects the three results in one slice and returns them in a single user message, after the `ToParam()` entry for that response.

**6. "The loop stops when a response yields no tool results."**
True. The exit test is a length check:

```go
if len(toolResults) == 0 {
	break
}
messages = append(messages, anthropic.NewUserMessage(toolResults...))
```